A general counsel answered setup questions about his role and his company's tools. He now wants to see where those answers went and why they matter for later memos.

The cold-start-interview skill in the employment-legal plugin, part of Anthropic's claude-for-legal repository, tells Claude to record them in the plugin's config file, `~/.claude/plugins/config/claude-for-legal/employment-legal/CLAUDE.md`. Three sections go immediately after that file's first section:

```
## Who's using this
## Available integrations
## Outputs
```

They follow the template in `${CLAUDE_PLUGIN_ROOT}/CLAUDE.md`. The sections drive two things across every skill in the plugin. The first is the choice of work-product header: lawyer outputs get the privilege header, and non-lawyer outputs get the "research notes, review with counsel" header. The second is feature-fallback behavior, meaning what a feature does when its connector is missing.